A freelance grant writer on a Pro plan has two concerns: some replies feel slower than others, and she sometimes reaches her usage limit sooner than she expected. She would like to understand how her choice of model affects both.

Anthropic's comparison dated November 12, 2026 rated the relative speed of its current models. Claude Haiku 5.5 was rated Fastest, Claude Sonnet 5.5 Fast, and both Claude Opus 5.5 and Claude Fable 5.2 Moderate. On usage, Anthropic said that on Pro, Max, Ultra, and Team plans, higher-priced models use a person's limits faster. The listed prices rose from Haiku 5.5 to Sonnet 5.5 to Opus 5.5 to Fable 5.2. One caveat applies to her plan: outside limited-time launch offers, Pro limits don't include Fable 5.2, which runs on usage credits there.